An engineer at a language-flashcard app adjusts his federation settings, reruns a service, and sees no sign that the change was used. A week earlier, a teammate had added an access token to the shared environment file so that everyone could run a cURL test against the Claude API.

The shared file is the likely culprit. `ANTHROPIC_AUTH_TOKEN` is the variable from which a cURL request can read an access token, for example to create a Claude Managed Agents session (beta). Wherever that variable is set, it takes precedence over the Workload Identity Federation settings, which govern how a workload exchanges its identity token for an access token.

The remedy is to remove `ANTHROPIC_AUTH_TOKEN` from the shared file and from any process that should rely on federation. Each person who runs the cURL test sets the variable only in the shell where that request runs.